**`@Generable` annotations and the Claude API call**

`@Generable` is the annotation from which Apple's Foundation Models framework returns typed Swift values. Anthropic pointed to this in its June 8, 2026 announcement of a Swift package for calling Claude through the framework: because the framework produces typed values from `@Generable` annotations, developers arrive at the Claude API call with clean inputs instead of raw user text.